**Q: We've been calling Claude on Amazon Bedrock with `anthropic.claude-opus-5-5`. Should I copy that same model string into my Microsoft Foundry request?**

Drop the prefix. Anthropic's example of the Claude Messages API on Microsoft Foundry names the model with its plain ID in the JSON request body:

```json
"model": "claude-opus-5-5"
```

The Amazon Bedrock example writes the same model with `anthropic.` in front:

```json
"model": "anthropic.claude-opus-5-5"
```

Both examples use a `model` field in the body, so the location stays the same and only the string changes. The word `anthropic` does appear in the Foundry request, but in the URL path: `https://$ANTHROPIC_FOUNDRY_RESOURCE.services.ai.azure.com/anthropic/v1/messages`.